Gabriel has connected his manufacturing company's new login service to Claude, tested it, and checked the groups. He is about to close the ticket, but the organization is still in the invitation-based mode that he chose during the move, and he wants accounts handled automatically again.

One step of the identity provider switch remains for a Claude or Claude Console organization, where applicable: re-enabling provisioning. The mode was set to "Invite only" under Global SSO Configuration on the "Identity and access" page, which stopped SCIM, the provider's directory sync, from automatically managing users.

Gabriel switches the provisioning mode by selecting either "Approve automatically (JIT)" or "Sync with SCIM." He configured SCIM with the new provider, so he picks "Sync with SCIM." He then clicks "Save Changes" to apply the new mode.